`Tools` does not hold Agent Skills in the Anthropic Go SDK. Skills are loaded through the request's `Container` field, using the `OfContainers` variant with an `anthropic.ContainerParams` that lists them. The `Tools` slice still has a job on such a request: it must include a code execution tool, since skills depend on one. The fragment below, for `client.Messages.New`, sets both fields, with `skills` being a `[]anthropic.SkillParams`.

```go
Container: anthropic.MessageCreateParamsContainerUnion{
    OfContainers: &anthropic.ContainerParams{Skills: skills},
},
Tools: []anthropic.ToolUnionParam{
    {OfCodeExecutionTool20260521: &anthropic.CodeExecutionTool20260521Param{}},
},
```